**`anthropic.Timeout` and the default HTTP client classes in 1.x**

`anthropic.Timeout`, `anthropic.DefaultHttpxClient`, `anthropic.DefaultAsyncHttpxClient` and `anthropic.DefaultAioHttpClient` are exported by version 1.x of the `anthropic` Python SDK for the Claude API. All four are unchanged from 0.x and already based on `httpx2`, the `httpx` fork that 1.x uses. They are the preferred choice wherever they let a module drop its `httpx` or `httpx2` import entirely:

```python
import anthropic

client = anthropic.Anthropic(timeout=anthropic.Timeout(60.0, connect=5.0))
```